**Change review: dropping a group override after a team reorganization**

*Proposed change.* In a Claude Enterprise organization, a group holds a `required` installation setting on an organization-owned plugin. The team's duties have changed, and the override should go. The Plugins API call in the Python SDK, using an Enterprise Admin API key with `write:plugins`:

```python
import anthropic

client = anthropic.Anthropic()

removed_setting = client.organization.plugins.installation_settings.remove(
    "rbac_group_01F3xQqQzXyWvUtSrQpOnMlK",
    plugin_id="plugin_01Hq3vX8kZcN2mB7pR4tY9wL",
)
print(f"plugin_id: {removed_setting.plugin_id}")
```

This sends `DELETE /v1/organizations/plugins/{plugin_id}/installation_settings/{target}`, with the group's `rbac_group_` ID, passed as the first argument, filling `{target}`.

*Impact on members.* People in the group fall back to the organization-wide value or to a setting from another of their groups, so not all of them necessarily end up in the same state.

*Risk to check first.* If the plugin has no organization-wide setting of its own, the value in force is its marketplace's `default_installation_preference`. An organization marketplace whose default was never set reports `not_available`, so members who fall back to it would move from `required` to `not_available`.

*Failure case.* A `404` results if the group holds no setting on this plugin, for instance because someone already removed it.

*Evidence for the change record.* The response has the type `plugin_installation_setting_deleted` and carries `plugin_id` and `target` where other objects carry an `id`, so record both. Comparing the plugin's `updated_at` before and after proves nothing, because a removal leaves it unchanged. The Activity Feed holds the record of the change.